Displaying an end date for a restriction or ban on a Claude API user profile means allowing for a missing value, since an open action's `expires_at` can be a time or `null`. The same action also tells you when it began (`opened_at`), why (`reason`), which kind it is (`type`, with the value `restriction` or `ban`), and how to identify it (`id`). All five fields sit on every item in the profile's `enforcement_actions` list, which shows open actions.